June 20, 2024 brought two releases from Anthropic on a single day, one a model and the other a feature. The model was Claude 3.5 Sonnet, and the feature was Artifacts. Their common availability date appears in the set of test questions and reference answers that the Claude Cookbook RAG (retrieval augmented generation) guide of July 2, 2024 uses for evaluation.